**One cloud configuration for a whole team**

A team that wants all members' Claude Code cloud sessions to run with the same configuration can get that on a Team or Enterprise plan. Setting it up takes an Owner, the role that handles everything on the **Cloud environments** admin page, self-hosted environments included; someone with the Admin role is unable to open the page. What the Owner creates there for all members is called a shared environment.